Delegation, Description, Discernment, and Diligence are four terms that each begin with D, and together they describe how to collaborate with AI. Because there are exactly four of them, they are known as the 4 Ds, and they make up the AI Fluency 4D framework that Claude Academy covers in "Collaborating with AI".